**Extending or upgrading Claude Max with a gift**

To have an existing Claude Max subscription extended or upgraded by a gift, the gifted tier has to match or exceed the Max tier the recipient already holds. Which of the two happens depends on how the tiers compare. Max subscribers on the web get this outcome when they redeem a Claude gift subscription at the same or a higher Max tier, whereas a lower tier yields account credit.